**Which opening lines are off limits for outreach emails in Anthropic's small-business plugin, and what goes there instead?**

The Slop Test in the plugin's outreach-composer skill bans eight openers, saying they read as generated whatever follows them:

- "I hope this email finds you well"
- "I hope you're doing well"
- "I wanted to reach out"
- "I came across your company and"
- "I've been following your work"
- "Quick question for you"
- "I'll keep this brief"
- "I know you're busy, so"

In their place, Claude is told to begin with the specific reason for writing, such as a permit filing, a mutual customer or the thing that happened. The file's sample of a good opener, from an invented scenario, is:

```
Saw you filed for the Kellogg Street building. Congratulations.
```